# Runbook for gateway operators supporting Claude for M365

This runbook is for the team that runs an LLM gateway, such as LiteLLM, Portkey or Kong, between the Claude for M365 add-ins (Excel, PowerPoint, Word, Outlook) and a model provider.

## Before rollout

1. Find out whether the deployment uses `gateway_api_format: anthropic`.
2. If it does, make sure the gateway answers `GET /v1/models`. A failure on that call stops sign-in with an error, so users cannot connect until the route works.

## When users report a 400

A 400 can also appear as "Something went wrong with your request". It means that your gateway or the cloud provider rejected the request.

1. Ask the user for the text under `Raw error`, available through Copy error details or the copy icon beside the error.
2. Look up the request in the gateway or provider logs, which record more than the add-in displays.

## When users report a 500 or another server error

Either the gateway or the cloud provider hit an internal error.

1. Read the gateway logs and look for upstream provider errors. For LiteLLM, one way is:

   ```bash
   docker logs litellm
   ```

2. Have the user send the request again.
3. Tell users to contact the IT admin if the error persists after retrying.

## Telling the two apart

A 400 is a refusal of the particular request, while a 500 is a failure inside the gateway or provider. The gateway logs are useful for both: on a 400 they add detail about the rejection, and on a 500 they can show an error that came from the upstream provider.